`review_expiry_days` is the one variable you may change on your own when reapplying the Enterprise Frontier Safeguards (EFS) Terraform file for Amazon S3; `transcripts_expiry_days` changes only if Anthropic gives you another number. Keep the region and all other values the same, and leave the bucket configuration, bucket policy, key policy, roles and role policies unedited. Don't apply the file where an older file was applied. Roles lacking the 20-character digest in their names, like `anthropic-efs-ingest`, would be deleted and Anthropic's access cut off. Leave them alone and contact Anthropic.